**Our offer-call slides always feel like the same boilerplate pitch. How can Claude Cowork make the deck about this particular person?**

Ask for personalized content in the prompt. When you request the HTML deck for the offer call, tell Claude Cowork it should cover "why we're excited about them" along with the role and the numbers. That phrase pulls specifics from the candidate summary into the screenshare, so the call opens on what the candidate brings rather than a generic pitch. For this to work, the candidate summary should be in the working folder you gave Claude access to in the Claude desktop app, since Claude reads its material from there.